**Q: So with Restream connected to Claude, I can pull up what viewers typed in chat during a broadcast that already ended, correct?**

Correct. The Restream plugin for Claude lets you read viewer chat messages and download the full chat history from past broadcasts. Two tools in its list match those jobs. The tool list_event_chat_messages lists the chat messages for an event, and get_event_chat_history_download_url returns a download URL for the chat history. You could use the first to look through what viewers said after a stream and the second when you want the complete history as a download.